A backend developer at a tutoring startup is considering adding a shared database so that repeated notifications can never cause an agent's job to run twice. Before building it, she asks whether the extra infrastructure is needed for correctness.

In the Modal self-hosted sandbox demo from Anthropic's claude-quickstarts repository, nothing depends on webhook deduplication. The demo's check on event IDs is held in container memory and is best effort, since Modal may serve a retry from another container. Two other properties carry the guarantee. Claiming a work item, the queued unit of work for a session, is atomic on the server. A session's Modal Sandbox is get-or-create, so `modal_sandbox_webhook.py` reuses a live one.

The webhook is only a wake-up signal. Each delivery drains whatever is queued in the self-hosted environment.